When one person builds a Skill to automate a routine task and everyone else can use it, a tool's value multiplies across teams. Airtree Partner Jackie Vullinghs gave this as the reason the venture fund came to treat one product as shared firm infrastructure, not only as a productivity aid for individuals. The product Vullinghs was describing is Claude Cowork, which lets Claude access local files and complete tasks autonomously.